**Fixing a parent-key `400` with `organization_ids`**

`organization_ids` resolves one specific `400` error in the Usage and Cost Analytics API's beta project reports (header `analytics-usage-cost-2026-08-24`). The error occurs when a parent organization's key groups or filters by project and one organization that the request reads has no access to project tags. List the other organizations in the parameter.

| Client | Name |
| --- | --- |
| curl | `organization_ids[]` |
| Java | `organizationIds` |
| PHP | `organizationIDs` |
| C# | `OrganizationIds` |
| Go | `OrganizationIDs` |

The remaining rules for parent organizations continue to apply.